**Where Zoom's Scribe sample falls short for production**

Job retry policy, durable queues and transcript storage are the three areas where a team building a production Zoom Scribe system will not find a complete reference in Zoom's sample code. That warning appears among the caveats in the Zoom plugin's Scribe samples validation, which characterizes the official zoom/scribe-quickstart as an app demo.